**`claudeOrganization/invoke`: the workspace-free path segment**

`claudeOrganization/invoke` takes the place of `workspaces/{workspace}/invoke` for certain routes on Claude Models on Google Cloud (Anthropic managed):

```text
https://claude.googleapis.com/v1/projects/{project}/locations/global/claudeOrganization/invoke
```

Three route families use it: organization-level routes under `/v1/organizations/`, user profile routes under `/v1/user_profiles`, and routes under `/v1/compliance/`. When you leave the base URL unset, the latest version of the SDK client (which is in beta) decides request by request whether this URL or the workspace URL applies.